**Q: What do I actually have to say to get the full TRES onboarding going? I don't want to trip it by accident either.**

The tres-onboarding skill in the TRES Finance plugin is meant to trigger only when you explicitly ask for the full pipeline for a new entity, customer or account. Requests like these are the intended triggers:

- "onboard a new entity"
- "set up a new account in TRES"
- "run the full onboarding flow"

Asking for one individual task is not supposed to start it, because those tasks have dedicated skills of their own in the plugin. The skill's description ends on the rule directly: "Only trigger when the user wants the full pipeline."